To decide which Claude model does a task best using a number rather than competing opinions, gather realistic inputs, record the answer you expect for each one, and settle on a way to grade whatever each model sends back. Those three ingredients make up a test for models, and that test is called an eval. Claude Academy's Introduction to Evals course notes that a useful one can begin small.